**Finding sessions stored under a custom project name**

A single `CLAUDE_CONFIG_DIR` can end up holding Claude Code sessions in two folders: one with a name you picked and one with the name derived from the working directory. `claude --resume <session-id>` reopens a session from either folder, and pressing `Ctrl+A` in the session picker, which `claude --resume` opens, shows the interactive sessions kept under the picked name. Any launch that leaves the custom name out reads and writes the derived folder, so pass an identical `CLAUDE_CODE_PROJECT_DIR_NAME` value on each start. The variable requires v2.1.234 or later.